When a Claude Console workspace stores data in your own bucket and also has Anthropic encrypt data under your key, you need two different keys. Encrypting the bucket falls to the key made when you create the bucket and roles, called the bucket's key. Encrypting your data falls to a key made in AWS KMS, Google Cloud KMS or Azure Key Vault and attached to the workspace: the customer-managed key (CMEK).